Prompt caching on the Claude API caches context that repeats between requests, and it ranks first among the cost levers Anthropic recommends trying. In Anthropic's tests, a research agent's cost fell by a factor of 4.8 to 7.2, and a small triage agent's cost dropped by 83% to 86%. Quality was unaffected, and responses came back faster.